An IT support technician, Hollis, gets a ticket: a developer's Claude Code setup for Amazon Bedrock keeps timing out while waiting for AWS. Hollis wants to know quickly whether Claude Code or the laptop's environment is at fault.

A single AWS command separates the two. In the same shell where the Bedrock setup wizard timed out, Hollis runs:

```bash
aws sts get-caller-identity
```

If this command hangs too, the stall lies outside Claude Code. It is in the network, the proxy, or the credential helper in the developer's AWS profile, and it needs fixing before the wizard is run again.

Hollis also tells the developer to finish any interactive sign-in before opening the wizard, since a helper waiting for input nobody can see is a common cause of this timeout. With an SSO profile named `myprofile`, that looks like:

```bash
aws sso login --profile myprofile
```